**Q: My hackathon team wants to use Claude Platform on AWS. Do we load a balance first and draw it down?**

No balance is involved. Claude Platform on AWS has no prepaid credits, and the only payment model is arrears (postpaid): you use the service and pay afterward.

Two schedules apply. Once an hour, Anthropic reports your usage to AWS Marketplace as a quantity of Claude Consumption Units (CCUs), the $0.01 USD billing unit for this platform. Invoices are then issued monthly.

When you budget, remember that the metered CCU amounts are pre-tax. AWS Marketplace is the party that handles tax.